**Q: Surely a Canopy sprint needs start and end dates before it can be created?**

It doesn't. In the Canopy build plan from Anthropic's archived riv2025-long-horizon-coding-agent-demo repository, the Zod `CreateSprintSchema` requires only a `projectId` and a `name` of 1 to 100 characters. The `goal`, `startDate` and `endDate` fields are all optional.

```typescript
export const CreateSprintSchema = z.object({
  projectId: z.string().uuid(),
  name: z.string().min(1).max(100),
  goal: z.string().optional(),
  startDate: z.string().datetime().optional(),
  endDate: z.string().datetime().optional(),
});
```

The full `SprintSchema` then adds a `status` that defaults to `'future'` (the other values are `'active'` and `'completed'`), an optional `completedAt` timestamp and a `velocity` number that defaults to 0.